`session_id`, `session_thread_id` and `tool_use_id` are optional query parameters of List Memory Versions, the beta Amazon Bedrock endpoint for Claude Managed Agents memory stores, and each one filters to writes made by an agent. `session_id` returns versions that an agent of that session wrote. `session_thread_id` returns versions that the agent of that thread wrote. `tool_use_id` takes an `agent.tool_use` event ID and returns only the version that this tool call appended, if it appended one.

```http
GET /anthropic/v1/memory_stores/{memory_store_id}/memory_versions?session_id=sesn_011CZkZAtmR3yMPDzynEDxu7
```